A skeptical simulation engineer has a question before letting an AI comment on his work: when he disagrees with it, can it support its claim with anything concrete?

One production example from Greptile's code review agent, built on the Claude Agent SDK, shows that happening. Greptile caught a precision calculation bug in PhysicsNeMo, an NVIDIA open-source repository. The engineer initially disputed the finding. The agent responded with additional evidence, namely comparisons to similar functions across the codebase and relevant git history, and the engineer acknowledged that the catch was correct. Anthropic's case study, which reports that Greptile ran on Opus 4.5, presents this multi-step investigation, in which the agent defends its findings with evidence, as what the agentic architecture enables.